To make a coding agent's instructions reviewable and auditable, Anthropic's AI-native SDLC playbook puts them under version control. Each change then leaves an entry in git history and goes to code owners for approval during pull request review, the same route that code takes. A second result is consistency, since everyone on the team works from one shared version. The file in question is CLAUDE.md, the project context Claude reads when a Claude Code session starts, and the playbook recommends committing it at the root of the repository.